**Building `/etc/claude-desktop-ssh.new`**

The following commands create `/etc/claude-desktop-ssh.new`, the replacement settings folder on a host for Claude Desktop SSH remote sessions. They check the kind of file system that holds `/etc`, make the folder with mode `0755`, and write `settings.json` with mode `0644`. Run them as root on the host, and put your own number in place of 60.

```bash
case $(stat -f -c %t /etc) in ef53 | 58465342 | 9123683e | 2fc12fc1) ;; *) echo "these lines are not for this kind of /etc"; false ;; esac &&
mkdir -m 0755 /etc/claude-desktop-ssh.new &&
printf '%s\n' '{"unattendedLimitMinutes": 60}' > /etc/claude-desktop-ssh.new/settings.json &&
chmod 0644 /etc/claude-desktop-ssh.new/settings.json
```

When `mkdir` reports that the folder exists, rename that folder and repeat the commands. Stop if they print `these lines are not for this kind of /etc`.